**Requirements of Attach Bundle (Claude Tag API, beta)**

Attach Bundle attaches a Claude Tag Bundle to a Slack channel or Slack workspace, and it has two limits. The channel or workspace must already be set up, because attaching never sets a channel up. A group direct message takes no Bundle, and a request for one returns 400.

```http
POST /v1/organizations/claude_tag/bundles/{bundle_id}/targets
```